**I'm about to flip on single sign-on for our Claude team this afternoon. It's just a toggle, right? Nothing to read first?**

There is something to read first. The Claude Help Center has an article written for this exact moment, titled "Important considerations before enabling single sign-on (SSO) and JIT/SCIM provisioning". As the title says, it is meant to be reviewed before you enable SSO, and it applies equally before you turn on provisioning with JIT or SCIM. The article sits in the collection "Identity management (SSO, JIT, SCIM)". Go through it before you move on to the separate setup articles in that collection, "Set up single sign-on (SSO)" and "Set up JIT or SCIM provisioning".